The multi round-trip request (MRTR) phase of a call ends, under SEP-2663 (the Model Context Protocol Tasks Extension proposal, created 2026-04-27), as soon as the server returns any `resultType` other than `"input_required"`. At that moment the keys of its `inputRequests`, the server's requests for client input, are consumed. The task phase starts with `CreateTaskResult`, the asynchronous task handle, and maintains its own `inputRequests` keys independently. SEP-2663 is Final and historical, and the current MCP specification carries the authoritative rules.